**Our script hit `rbac_group_owner_access_unconfirmed` from the Claude organization API. It sounds temporary, so a retry should clear it, right?**

No, retrying the same request will not help. This error code means the Claude organization API could not finish checking whether an RBAC Group in the request grants owner access, and so it made no change. The response has HTTP status 400, and its details object is `RBACGroupOwnerAccessUnconfirmedErrorDetails`:

```
error_code: "rbac_group_owner_access_unconfirmed"
```

Make the change in the organization's admin settings in Claude. A related code, `rbac_group_grants_owner_access`, covers the case where a role attached to the group does grant owner access.